`CLAUDE_STREAM_IDLE_TIMEOUT_MS=300000` undoes a change that Claude Code 2.1.354 made to Amazon Bedrock requests. Under that change, requests made with betas off or after a failed stream wait up to 15 minutes and retry less. The longer wait and reduced retrying don't apply when `CLAUDE_CODE_RETRY_WATCHDOG` is set.

```
CLAUDE_STREAM_IDLE_TIMEOUT_MS=300000
```